**No feeds configured in reg-feed-watcher. What gets checked?**

Only the Federal Register API, which is free. The reg-feed-watcher skill, part of the regulatory-legal plugin in Anthropic's claude-for-legal repository, tells Claude to run that single feed when the feed configuration is empty and to append an explanation: "This output used only the free Federal Register API because your configuration doesn't list direct RSS or paid feeds." The appended note also says how to widen coverage. Either run `/regulatory-legal:cold-start-interview --redo` or add feeds by editing `~/.claude/plugins/config/claude-for-legal/regulatory-legal/CLAUDE.md`. The Federal Register API covers all US federal agencies, while direct RSS means feeds fetched from a regulator's own URLs listed in that file.